A warehouse assistant keeps one conversation open for a whole shift. At noon an administrator adds a "bin location" field to the stock-lookup function. The developer's options seem poor: leave running chats on the old shape, or rewrite the tool list and lose the cached prompt.

A third route arrived on September 22, 2026, when the Claude API added tool definitions inside a mid-conversation system message, a system message placed partway through the chat. It was released in beta with the `inline-tools-2026-09-15` header. A `tool_addition` block in that message can carry the tool's full definition:

```
tool: {"type": "tool_definition", "definition": {...}}
```

The assistant sends the revised schema this way, without editing `tools` and without invalidating the prompt cache. The same mechanism can add a new tool or move a server tool to a newer version, and the same header covers adding and removing tools by reference.